A genealogy site is building two things on the Claude Messages API: an open-ended chat about family history, and a report writer that combines fixed instructions, an archive summary refreshed now and then, and a per-request question. The developer has been hand-tracking which text to mark for reuse in both.

Claude prompt caching offers a method for each. For the multi-turn chat, automatic caching is the starting point: a single top-level `cache_control` field, with breakpoint management handled by the system as the conversation grows. For the report writer, explicit breakpoints (`cache_control` on individual content blocks) separate sections that change at different rates.

Either way, stable and reusable material, such as system instructions, background information, large contexts and frequently used tool definitions, performs best at the beginning of the prompt. The developer should analyze cache hit rates regularly and adjust.